**Q: I cached my system prompt and figured that was everything. But my interview-practice bot resends a transcript that keeps getting longer. Can the Claude API cache that as well?**

Yes. For a multi-turn conversation, add a breakpoint (a `cache_control` marker, which ends a cached prefix) on the last content block of the turn you appended most recently. In index notation, with the last user turn as the final message:

```
messages[-1].content[-1].cache_control = {"type": "ephemeral"}
```

The next request then reuses the entire prior conversation as its prefix. Repeat this as each turn is added. Claude prompt caching matches exact bytes from the start of the prompt, so resend the earlier turns unchanged; editing an old message invalidates everything that follows it.